A research software engineer is studying how others structure long, multi-stage instructions for Claude. Her worry is that loading every stage's directions at the start fills up the working context before any real work begins.

The clinical-trial-protocol-skill in the anthropics/life-sciences repository handles this with on-demand loading. Each step of its workflow has a subskill, a markdown file of instructions for that step alone. The skill tells Claude to read a subskill file only when its step is ready to execute, and then to execute all the instructions inside it. The wording is direct: "Do NOT read subskill files in advance. Only read them at the moment of execution." The skill's stated reason is that pre-reading all subskills wastes context and memory. For example, `references/03-protocol-intervention.md` is opened only when Step 3 runs.